A game studio's writer-programmer generates dialogue for shopkeeper characters with Claude on Amazon Bedrock. In his Python script he supplies a marker string at which generation should halt. Some lines come back short, and he wants to know whether his marker ended them or Claude was simply done.

That marker is a stop sequence, and the stop reason on the response answers his question. When `response["stopReason"]` equals `"stop_sequence"`, Claude encountered a stop sequence that he provided. A value of `"end_turn"` would instead mean that the model finished generating, and `"max_tokens"` would mean that it reached the output limit.

```python
if response["stopReason"] == "stop_sequence":
    print("Stopped at a provided stop sequence")
```

If he later adds tools and a loop that continues only on `"tool_use"`, a `"stop_sequence"` result will end that loop.